# Review: a draft help article on adding custom connectors to Claude

A colleague drafted this note about custom connectors, which are remote Model Context Protocol (MCP) servers added to Claude by URL:

> "Open claude.ai/customize/connectors, paste the URL, and you're done. It's the same on every plan."

**Comment 1: the plans follow different paths.** The Connectors directory at claude.ai/customize/connectors is the starting point on Free, Pro, Max, and Ultra, where people add a connector to their own account. For a Team or Enterprise organization, an Owner starts at **Organization settings > Connectors** (claude.ai/admin-settings/connectors).

**Comment 2: spell out the individual path.** Select **Add**, then **Add custom connector**. Enter the remote MCP server URL, plus a name if asked, and click **Continue**. Check the name and sign-in settings, enter any credentials the server needs, and click **Add**. Finish by clicking **Connect** if it's shown and signing in if the server asks.

**Comment 3: spell out the organization path.** Select **Add** or **Add connector**, then the option for a custom connector, choosing **Web** if Claude asks for the connector type. Enter the server URL and click **Continue** if the dialog shows it. Check or enter the name, choose how people sign in, enter any needed credentials, and click **Add**.

**Comment 4: the warning is missing.** It's true that any third-party connector can be added once you have the URL of its remote MCP server. Those connections can go to unverified services, though, and Claude can access and perform actions within them. The article should tell readers to review the Security and privacy guidance before adding one.